Three months of vendor documents have piled up in one folder, and Lena, a vendor manager, has to run the same policy check on every file. Her spreadsheet of notes stalled after the fourth one.

Claude Tag handles batch reviews from Slack. Lena names two things in her message, the folder and the policy:

```text
@Claude go through each document in the vendor-docs folder and check it against the data-handling policy. Post a table with one row per document: what it covers, what's missing, and anything unclear.
```

Claude reads the folder and the policy from the channel's connected tool, such as Google Drive, and answers in the thread. Asking for one row per document sets limits on the work, so the review returns in a form Lena can check file by file.